An operations engineer imports a two-million-row spreadsheet through a Model Context Protocol (MCP) server. The server sends a status update after every single row, and the client's interface stutters under the load. The server team says the client should cope, while the client team says the server should send fewer updates.

MCP specification version 2026-07-28 assigns the job to both of them. For progress notifications, the `notifications/progress` messages that report on a running request, both parties SHOULD implement rate limiting to prevent flooding. A server MAY send notifications at whatever frequency it deems appropriate, so the import server can report once per large batch of rows instead of once per row, with a `progress` value that increases each time. The client should apply rate limiting of its own too, since the frequency is the server's choice and another server may send updates more often.